**Does strict tool use get different Zero Data Retention treatment from JSON outputs on Claude Platform?**

They are treated alike. Strict tool use (`strict: true` on tools) runs through the same grammar pipeline as JSON outputs (`output_config.format`), so one set of terms covers both structured outputs features.

Their eligibility for Zero Data Retention (ZDR) is qualified, and restrictions apply to Covered Models. Your prompts are not stored, and neither are Claude's outputs. The single item that gets cached is the JSON schema, kept for up to 24 hours since its last use. That window counts from the most recent use of the schema rather than from the first time you sent it.